**Decision guide: which tool tests a Claude Code plugin?**

Three tools examine plugins and skills, and each answers a different question.

*Are the plugin's files well formed?* Use `claude plugin validate`. It looks for syntax and schema errors in the files and is not a test of behavior.

*Is one skill improving as you edit it in a conversation?* Use the skill-creator plugin. It runs a comparison similar to a plugin eval from inside a Claude Code conversation and keeps its cases in its own `evals/evals.json` format.

*Does the working plugin lead Claude to the right outcome?* Use `claude plugin eval` (Claude Code v2.1.269 or later). This shell command runs a suite of cases, each made of a realistic prompt and at least one grader, and scores the results. Graders are pass/fail checks: a regex over the reply, a test of whether a tool was called, or a rubric applied by a second model.

Pick `claude plugin eval` when you are a plugin or skill author whose plugin already works, or when your team gates plugin changes in CI, and you want to do any of these:

- Measure how reliably the plugin produces the right outcome.
- Catch regressions after a plugin edit or a new model release.
- Learn what the plugin adds over having no plugin.

The last goal relies on the no-plugin baseline. A case's runs are repeated without the plugin, which gives a `WITH` score and a `W/OUT` score, and their difference `Δ` is the plugin's contribution. Some cases run only with the plugin.

Cases don't carry over between tools: skill-creator can't read the case files of `claude plugin eval`, and `claude plugin eval` can't read `evals/evals.json`.